**Native Claude Code uninstall on macOS, Linux, or WSL**

A native installation of Claude Code, meaning one made by the native installer, is uninstalled on macOS, Linux, or WSL by deleting the binary and the version files:

```bash
rm -f ~/.local/bin/claude
rm -rf ~/.local/share/claude
```

The installer also added a `PATH` entry, which is removed by hand. Look through the shell startup files, `~/.zshrc` for example. Wherever the comment `# Added by Claude Code's installer` appears, delete that comment along with the `PATH` line beneath it.